**Keeping Claude Desktop and Claude Code sign-in independent**

An administrator may later want to switch off gateway sign-in for Claude Code while leaving Claude Desktop working, or the reverse. That control comes from giving each app its own client at the identity provider. So even where Claude Desktop is already registered, setting up company-account sign-in to an LLM gateway (Claude Code v2.1.347 or later) starts with a new registration for Claude Code. Its type is native or public client, and its client ID is copied for use as `clientId` in `inferenceIdpOidc`.